**Grab's merchant AI is basically a help desk bot for app questions, correct?**

That undersells it. Anthropic's Grab case study describes the Claude-powered Merchant AI Assistant as a business advisor that goes beyond a simple help desk. It makes strategic recommendations by suggesting new menu items based on local trends and competitor analysis. It offers marketing insights, advising on effective promotional campaigns when competitors boost their sales through promos. It also supports business analysis, helping merchants examine their performance data and identify opportunities for growth. Guidance on using the GrabMerchant app is one function among these.